**Briefing: Contentful MCP tools for content types, concepts and AI actions**

*Subject.* Contentful MCP is a plugin in the Claude marketplace, found at claude.com/marketplace/plugins/contentful-mcp and presented under the line "Manage your content from Claude." Its listing names the tools, or individual operations, that the plugin offers. This briefing groups three families of them by the kind of Contentful object that appears in the tool name.

*Content types.* Four listed tools carry `content_type` in their names. Two address the type as a whole, `create_content_type` and `delete_content_type`. The other two address a field of a type, `delete_content_type_field` and `disable_content_type_field`, so deleting a field and disabling a field are separate tools.

*Concepts and concept schemes.* The listed tools here come in matching create and delete pairs. For concepts they are `create_concept` and `delete_concept`. For concept schemes they are `create_concept_scheme` and `delete_concept_scheme`.

*AI actions.* This family includes a create and delete pair as well, `create_ai_action` and `delete_ai_action`. It also includes two tools whose names begin with `get`: `get_ai_action`, and `get_ai_action_invocation`, which is named for an invocation rather than for the action itself.

*Naming pattern.* All twelve names are written in lowercase with underscores, with a verb first and the object after it. The verbs across these three families are create, delete, disable and get.